The quarterly estimate example in tax-season-organizer, a skill in Anthropic's Small Business plugin, gives June 16, 2025 as the due date of the Q2 2025 estimated tax payment. The date appears in the calculation step as "Q2 payment due June 16" and again in the summary delivered to the fictional sole proprietor, Sarah, which shows about USD 15,700 due by June 16, 2025.